The Client ID and Client Secret are the app credentials that Zoom's app build flow generates automatically. As the Zoom plugin's Team Chat Environment Setup guide (in Anthropic's knowledge-work-plugins repository) explains, each of the two exists for both the Development and the Production environment. The guide adds a note that development and production credentials are different, so an app has one pair for each environment.